**Traffic to `api.anthropic.com` shortly after a local session starts**

A request to `api.anthropic.com` during the first ten minutes of a local Code session, in a third-party (3P) deployment of Claude Desktop, can be the session asking for Anthropic's plugin list. Sessions started doing this on 2026-11-24 with v7.37095.0. One setting is enough to end the request, and it ends automatic plugin updates as well: `false` for `userPluginMarketplacesEnabled`, `true` for `disableNonessentialTelemetry`, or `true` for `disableAutoUpdates`.